Email chains that sit behind onboarding, performance reviews and time-off approvals can be swapped for structured workflows, letting an HR team handle each process in a single place from the request through to its completion. The Claude Marketplace listing that describes this, under the heading "HR and people operations," is the one for Base44, a platform for building internal apps without a developer.